A single seat covering Chat, Claude Cowork and Claude Code is what a company can give each employee through one of the options Anthropic lists for working with Claude and AWS. Enterprise admin controls are part of the same option. Companies that want this combination for their employees find it under the name Claude Enterprise in AWS Marketplace.